A statistical programmer spends most of his day in Claude Code and wants to ask Medidata platform questions there. He is signed in to Claude Code with a personal account, while his work account is the one he uses in the Claude app.

The Medidata connector, which links Claude to Medidata platform data, is set up in Claude first and then used from Claude Code through the same account. He starts by connecting Medidata in Claude: Settings > Connectors, find "Medidata", click "Connect", and follow the authentication instructions. Next he signs in to Claude Code with that same Claude account. Because he is on a different one, he switches by running:

```
/login
```

He then restarts Claude Code. To check the result, he runs `/mcp` and looks for the connector in the claude.ai section of the list.